# Where the self-hosted Agent Proxy gets credentials

Claude Code's self-hosted Agent Proxy runs in an organization's network and forwards its sessions' requests. It can add a credential to a request, and the credential comes from one of three sources, which differ in who holds the secret.

## The secrets file

The first source is a YAML file on the proxy's machine. An entry lists the hosts that the secret may go to and names the place to read it from, such as a file, an environment variable, AWS Secrets Manager, or Google Cloud Secret Manager. The proxy does the reading itself.

## The proxy's cloud identity

A proxy running on AWS or Google Cloud can act as the identity of its machine or pod, signing requests or getting tokens as that identity. A request signed with the AWS identity, or carrying a token from the Google Cloud identity, has that identity's permissions. For that reason, the identity should hold only the access that sessions need.

## The organization's settings

The third source is a bundle of credentials saved in **Organization settings > Claude Tag** (https://claude.ai/admin-settings/claude-tag). Anthropic stores these. What the proxy receives depends on the kind of credential:

| Saved credential | What the proxy gets |
| :- | :- |
| Static secret, such as a bearer token, a password, or an AWS secret access key | The secret, when a request needs it |
| Private key or Google Cloud service account key | Only a token made from the key, with a lifetime set by the provider; the key stays with Anthropic |
| OAuth sign-in to a service, as a bundle credential | That service's access token |